**My org uses CMEK. No migration options, no "Close your personal account." Bug?**

That's expected behavior. When a Claude Enterprise organization has turned on HIPAA readiness or customer-managed encryption keys (CMEK), it can't receive data from a personal account. Members therefore don't see the voluntary migration choices, such as "Bring what you can" and "Start fresh," and the "Close your personal account" item in Settings > Account isn't shown either.

Your personal Claude account stays as it is. Either setting alone has this effect; the organization doesn't need both turned on.